**Trying Claude Code spell checking for one session**

You can get typo underlines in the Claude Code prompt input for just one session, leaving your user settings untouched. With aspell, hunspell, or ispell available on your `PATH`, write this into a JSON file, named for example `spellcheck.json`:

```json
{ "spellcheck": { "enabled": true } }
```

What limits it to the one session is passing the file at startup through the `--settings` command-line flag:

```bash
claude --settings spellcheck.json
```